Routine conflict-of-interest form reviews used to consume significant time for Anthropic's employment lawyers, by the company's account. The reviews concern employees who wish to do consulting or join the board of a nonprofit. To speed up that review and relieve the lawyers of the routine cases, Anthropic's legal team uses a Claude-powered workflow, the Outside Business Activity Request Form.